**`efs-2026-10-01` and `2026-10-21` in an activation request**

The values `efs-2026-10-01` and `2026-10-21` appear as header values in Anthropic's example requests to `POST /v1/organizations/external_storage/{external_storage_id}/activate`. The first is sent in `anthropic-beta`, a header typed as an array of `AnthropicBeta` values. The second is sent in `anthropic-version`, a string header marked optional. The endpoint that accepts both headers is Activate External Storage, the Claude API beta method for verifying a pending bucket in the organization's own cloud account and making it available.

```
anthropic-beta: efs-2026-10-01
anthropic-version: 2026-10-21
```